Code artifacts, which have the ID prefix `cart_`, are a kind of artifact that Claude can create in a claude.ai chat. They are not included in the `artifacts` array of messages returned by the Claude Compliance API's Get chat messages endpoint. A Claude Enterprise organization retrieves them with List code artifacts, which returns them but does not identify the chat that each one came from.